A new hire on a support-tools team is told to keep an eye on the library behind their Zoom integration, but nobody has said where to look. The rivet-sdk skill of the Zoom plugin, a partner-built Claude plugin in the anthropics/knowledge-work-plugins repository, lists three version signals for Rivet, the `@zoom/rivet` package.

The first is local: the `@zoom/rivet` package version in the project's `package.json`. The second is the TypeDoc reference under `zoom.github.io/rivet-javascript`, where the modules, classes and type aliases are documented. The third is the changelog at https://developers.zoom.us/changelog/, where updates appear.

Those three places fit the way the skill frames a Rivet upgrade, which includes checking package release changes and underlying Zoom API and event payload changes. The new hire can note the version in `package.json`, then read the TypeDoc pages and the changelog for what has changed.